"Should we just bake the proxy's root certificate into every container?" asks a developer at a regional bank of vending machines, whose restocking server is being reached through an MCP tunnel in Claude Enterprise. The office proxy decrypts outbound TLS traffic, and adding the certificate everywhere looks like the quickest fix.

The better approach is narrower. An image in the tunnel stack has to trust the forward proxy's certificate authority (CA) only when the forward proxy inspects that image's connections. Trust has a cost, because it is what lets the forward proxy read tokens. First decide whether the forward proxy inspects all connections or exempts the tunnel client. Then rebuild only the images that this decision calls for, out of `tunnel-client` and `tunnel-gateway`. Exempting the tunnel client, for example, hides the connect token from the forward proxy, so `tunnel-client` is not rebuilt in that case.